**Do Claude Code hooks have to be shell commands?**

I'd like one hook to call my web service and another to have a model judge something. Possible?

**Answer:** Yes. Every Claude Code hook has a `type` field that decides how it runs. Most hooks use `"type": "command"`, which runs a shell command, but four more types exist:

- `"type": "http"` POSTs the event data to a URL, which suits your web service.
- `"type": "mcp_tool"` calls a tool on an MCP server you have configured.
- `"type": "prompt"` performs a single-turn LLM evaluation.
- `"type": "agent"` performs multi-turn verification and has access to tools.

For the judgment call, choose between `prompt` and `agent`. Agent hooks are experimental and may change, so keep that in mind before building on them.